**Matching research depth to threat level**

Not every competitor deserves the same amount of digging, so research effort can be scaled to how much of a threat each one poses, from exhaustive at Level 1 down to minimal at Level 4. That scaling governs how detailed competitor information is collected once `current_phase == "research"` holds true. The stage triggered by that condition is Phase 2, called Research, in the asset-comps skill that Anthropic keeps in its anthropics/life-sciences repository on GitHub.